"Communicating clearly" gives Claude Fable 5.2 specific writing directions through the system prompt. Key points come in the first few sentences, and ideas follow progressive disclosure, so early lines never rely on things defined later. Terms or abbreviations made up during the work are replaced by saying what the thing is. Bullets are for lists of separate items, connected ideas get flowing prose, and concision must not remove key context. On sentence style, the text says:

```text
Write mostly in the style of ASD-STE100 Simplified Technical English: short sentences, one idea per sentence, active voice, and consistently using the same word for the same thing.
```